**Can I treat "0.x to 1.x" and "up to 2.x" as one long upgrade ticket for the Anthropic Python SDK? It's all the same package.**

It is the same `anthropic` package, but these are two distinct migrations, and it helps to track them separately.

The 0.x to 1.x upgrade is an SDK cleanup. Long-deprecated surface goes away, the HTTP layer becomes `httpx2`, and Python 3.10 becomes the floor. When it's finished, your requests carry Claude API version `2023-06-01`, which is what 1.x sends.

Going to 2.x is handled as an API version migration, because 2.x sends `2026-10-21`. Completing the 1.x work doesn't accomplish that move, and a project that decides to stay on 1.x only needs the first migration.